**Controlling how often Claude Code asks for approval**

Some users want to approve every edit and command, while others want Claude Code to work with few interruptions or to plan before changing anything. Claude Code serves these needs with several permission modes: Manual, Accept edits, Plan mode and Auto mode. No single one of them is the starting mode for everyone, because the installed Claude Code version and the user's settings determine which mode a fresh session opens in.